**Does `found` mean Anthropic got every sensitivity label on the file?**

No. In an Inference hooks file frame (file checks are in beta, for Claude Enterprise organizations), `found` is the `sensitivity_labels.type` answer that comes with a `labels` list, and that list can be incomplete or have no entries at all. Suppose your AI security server compares each `label_id` with its blocked GUIDs and nothing matches. The file may still carry one of your organization's Microsoft Purview labels, so a missing match isn't proof that it has none.

Handle the empty list as its own case: when `labels` is empty, apply whatever policy your organization uses for unlabeled files.